Priya maintains a mobile app and has written a dozen long playbooks for Claude Code covering release steps, localization rules and database migrations. She hesitates to add more because she assumes that every page gets read at the start of each session and crowds out her actual code.

Skills in Claude Code load on demand, so playbooks packaged as skills don't behave that way. When a session starts, Claude sees only each skill's description. The full content of a skill enters the context window, the space that holds conversation history, file contents and command outputs, only when that skill is used. On a day of bug fixing, Priya's localization skill contributes its description and nothing more. Its full text loads when it is actually used. She can run `/context` to see what is taking up space.